"Operations visible to others" is one of three categories of action that warrant user confirmation in the autonomy-and-safety sample prompt for Claude Opus 4.6, alongside destructive operations and hard-to-reverse operations. The category is defined by four examples:

```text
- Operations visible to others: pushing code, commenting on PRs/issues, sending
messages, modifying shared infrastructure
```

With this line in its prompt, Claude Opus 4.6 is told to ask the user before taking a step of this kind.